# Worked Example: A Weekly Status Report in Claude Cowork

Dana, a project coordinator, builds a status report every Friday. She copies updates from Slack and Gmail, checks her calendar, reads figures off a vendor portal and pastes everything into a document. The task is a strong candidate for Claude Cowork, the mode of the Claude desktop app for delegating work, because it spans multiple tools, ends in a deliverable she assembles by hand and recurs weekly. Its value lies in the doing.

**Setup.** Dana points Cowork at a folder on her computer that holds earlier reports. She connects Gmail, Slack and her calendar, then describes what she wants done:

> "Put together this week's status report in the style of the ones in this folder, using this week's email, Slack updates, meetings and the vendor portal figures."

**What happens.** Claude makes a plan and works through the steps inside Dana's own environment:

- *Files:* it reads the earlier reports in the folder.
- *Apps:* it pulls context from the connected email, messaging and calendar. A connected drive or CRM could supply context in the same way.
- *Browser:* the vendor portal has no connector, so Claude in Chrome reads and acts on the page itself. This route covers dashboards, portals and anything behind a login.
- *Tools:* Claude takes action with them, where advice alone would only tell Dana what to do.

**Result.** Claude saves the finished report back to Dana's folder as a real file.